# Comparing license values for a Claude Code plugin

The `license` field in a Claude Code plugin's manifest, `plugin.json`, is a string containing an SPDX identifier, a short code for a software license such as `"MIT"`. The full list of identifiers is at https://spdx.org/licenses/. The plugin-dev plugin's manifest reference names six common values and characterizes each:

| Value | Characterization |
|---|---|
| `"MIT"` | Permissive, popular choice |
| `"Apache-2.0"` | Permissive with patent grant |
| `"GPL-3.0"` | Copyleft |
| `"BSD-3-Clause"` | Permissive |
| `"ISC"` | Permissive, similar to MIT |
| `"UNLICENSED"` | Proprietary, not open source |

Four of the six are permissive, and `"Apache-2.0"` is the one among them described as carrying a patent grant. `"GPL-3.0"` is the only copyleft entry, and `"UNLICENSED"` is the value for a proprietary plugin.

More than one license can be expressed in a single string:

```json
{
  "license": "(MIT OR Apache-2.0)"
}
```

A separate field, `repository`, records where the plugin's source code is kept. It accepts two shapes. The shorter is a URL string such as `"https://github.com/user/plugin-name"`. The detailed one is an object that carries a `type` (for example `"git"`), a `url`, and a `directory` (for example `"packages/plugin-name"`). A manifest can combine the two fields like this:

```json
{
  "license": "MIT",
  "repository": "https://github.com/user/plugin-name"
}
```

The reference lists source code access, issue reporting, community contributions, and transparency and trust as the uses of `repository`.